**Where is the tool search count in `usage`?**

*I'm building cost tracking for the Claude API. I expected a per-search counter under `usage.server_tool_use`, since tool search is a server tool, but there's nothing. Is that a bug?*

It's expected. The tool search tool runs server-side to find and load tool definitions on demand, but it is not metered as a separate server tool. The response's `usage.server_tool_use` object has no tool search field, so there is no counter to read.

What you do track is input tokens. When a search loads tool definitions into Claude's context, those definitions count as input tokens, the same as any other tool definition. Your tracker should account for them through input token usage.